**Desktop extensions for internal documentation**

Desktop extensions serve several enterprise use cases, and one of them is giving Claude access to internal documentation and knowledge bases. Enterprises build the extension as an installable package for Claude Desktop that runs a Model Context Protocol (MCP) server locally on the user's machine, from which it can connect to systems behind the company firewall.